Rosa oversees dozens of Slack channels at a university department and wants Claude on one model she has chosen. Her plan was to open each channel's settings and pick it one at a time.

Claude Tag makes that unnecessary through inheritance. A workspace or channel with no **Model** setting of its own shows **Inherit** and takes the model from its parent. Rosa should set a specific model in the organization's **Model** row at `claude.ai/admin-settings/claude-tag` rather than leaving it unset. Every workspace and channel without an override then follows it.

Overrides still count: a channel's own setting overrides its workspace's. If one channel seems out of step, Rosa can read the line under its **Model** setting, which names the model in use and the scope (channel, workspace, or organization) that it comes from.